For upgraded projects, Delete project in the Compliance API can miss older sessions. When a classic claude.ai project has been upgraded to the new projects experience, sessions from before that upgrade can remain after the new project is deleted. Up to the moment of the delete, the API lists those sessions under the new project, so appearing in that listing is no guarantee of removal. The endpoint serves Claude Enterprise organizations only.